**Q: My MCP client has an ID Token from the company identity provider. I assumed I could send that straight to the MCP server. Wrong?**

Under the Enterprise-Managed Authorization extension for the Model Context Protocol (MCP), two exchanges come first.

Your client takes its stored ID Token to the enterprise identity provider (IdP) and exchanges it for an ID-JAG, an Identity Assertion JWT Authorization Grant. The IdP evaluates policy before it responds with one.

Next, the client sends a token request carrying the ID-JAG to the MCP Authorization Server. That server validates the ID-JAG and returns an MCP access token.

The access token is what your client uses to call the MCP API on the MCP Resource Server, which answers with data. The chain is ID Token, then ID-JAG, then MCP access token.